# Worked example: three conflicts in one sync

A Claude Managed Agents (beta) session runs in a self-hosted sandbox with a memory store attached as `access: "read_write"`. The worker, the process you run to serve the session, has copied the store to `/mnt/memory/user-preferences/`. Between two syncs, the agent and another writer to the store each touch the same three memories.

A conflict is a memory that changed on both sides, in the store and in the sandbox, since the previous sync. Deleting a memory counts as changing it. All three files below qualify, and the worker settles them at the next sync.

| File | Store | Sandbox | After the sync |
| --- | --- | --- | --- |
| `tone.md` | Edited | Edited | The file holds the store's version |
| `units.md` | Edited | Deleted | The store's version is back on disk |
| `editor.md` | Deleted | Edited | The memory exists in the store again |

**`tone.md`.** Both sides have new text, so the store's version overwrites the file. The agent's edit is gone.

**`units.md`.** The agent removed the file while the store received an update. The worker writes the updated memory back into the sandbox, which cancels the agent's deletion.

**`editor.md`.** Here the sandbox's content survives. The worker re-creates the memory from the local file, and the deletion made in the store is undone.

For `tone.md` and `units.md`, the agent's tool calls had already succeeded, and no message reaches the agent afterward. An operator who wants to know about these two losses has to read the worker's log, where a warning is the only sign of them.